**Briefing: the numbers in Anthropic's AirOps case study**

AirOps is a software startup in North America. It helps marketing teams at companies including Ramp, Kayak, Chime, Carta and Rippling understand how their brand appears in AI search and produce content that earns more visibility. Claude works on both sides of the platform: it writes long-form content, and it evaluates that content before it ships.

*Company results.* Anthropic's case study reports that in the year before it was written, AirOps grew revenue 5x and doubled internal productivity. After engineering adopted the Claude Agent SDK, a set of tools for building agents on top of Claude Code, the path from prototype to production shrank from months to weeks.

*Where the 2x figure comes from.* The productivity number is a team consensus, gathered when AirOps polled its staff on the impact of Claude Enterprise and Claude Code. Individuals reported saving 20 to 40 hours per week. One person said they finished two weeks of work in a single week. Another described spending 15 to 20 hours per week in Claude Enterprise and a further 40 hours weekly in Claude Code.

*Customer results.* The case study gives outcomes for three companies using the AirOps platform:

- Chime saw citations rise 3x while the time spent creating content fell by 89%.
- Carta went from 5 to 20 top-of-funnel articles per quarter. That is four times the earlier output, which is the same as the reported 300% increase in content velocity. Pages built with AirOps had a 75% citation rate.
- LegalZoom shortened its Reddit response workflows from 48 hours to under 30 minutes.